Four Claude Opus versions, one Sonnet, one Haiku and Claude Fable 5 make up a seven-model list on the Claude API. The Opus IDs are `claude-opus-4-8`, `claude-opus-4-7`, `claude-opus-4-6` and `claude-opus-4-5-20251101`. The rest are `claude-sonnet-4-6`, `claude-haiku-4-5-20251001` and `claude-fable-5`. These are the supported models for service tiers, the feature that sets how requests are prioritized. Its status on the Claude API is stable, although it carries a legacy warning and Priority Tier commitments cannot be purchased anymore.